"Fallback models" is the title of an Anthropic reference for Claude Platform, and it settles two questions about refused requests. One concerns eligibility: which models can take over a request that another model declined. The other concerns the request itself: what to change in it when one of those models takes over. A developer who is choosing a second model, or preparing a request for that model, consults this reference.